Placing an order or sending a message as soon as Claude streams the matching tool call carries a risk: the response that contained the call may still be refused. A safety classifier, which looks for possible policy violations during streaming, can step in after the tool call has gone out. The safeguard in the Claude API is to delay every tool with side effects until the stream delivers its stop reason, which reads `"refusal"` when the classifier stopped the response.